Someone who has written a hook script for a Claude Code plugin, meaning a script that runs in response to a Claude Code event, can have it reviewed for common issues and compared against best practices by a dedicated development tool. That tool is `hook-linter.sh`, which Anthropic's plugin-dev toolkit includes under `scripts/` in its hook-development skill.